Send Claude the message "Write a short guide on recursion" through Google Cloud's Vertex AI, and the reply can come in two forms. In the plain form, the assistant message is a text block. In the other, the guide sits in a text block that is preceded by a separate thinking block, which records Claude's reasoning process. The two-block form appears when the request has extended thinking enabled.